An accounting tool that reconciles invoices is pinned to an older Claude model, one that predates adaptive thinking. Its maintainer wants the model to work through mismatched totals before giving a verdict, without upgrading yet.

On such older models, the Claude API turns on extended thinking with a fixed token budget: `thinking: {type: "enabled", budget_tokens: N}`. Two limits apply to N. It has to be at least 1024, and it has to be less than `max_tokens`. These Python SDK arguments satisfy both:

```python
max_tokens=16000,
thinking={"type": "enabled", "budget_tokens": 4096},
```

A budget of 500 would fall under the minimum, and 16000 would break the second rule by equaling `max_tokens`. This form is for older models: Fable / Mythos 5/5.1/5.2, Opus 4.6+ and Sonnet 4.6+ use `{"type": "adaptive"}` instead.